# How a Claude Tag session begins

Claude Tag is Anthropic's Slack app for giving Claude tasks by tagging `@Claude`. It runs the same engine as Claude Code, but the work doesn't happen on the requester's computer. A tagged task starts a session in a sandbox that the organization configures, and that sandbox is the same infrastructure that runs Claude Code on the web.

People who have used Claude Code on the web will recognize the model. A Claude Tag session works from a fresh clone of the repository rather than from files on anyone's machine, and the `CLAUDE.md` files and skills that were checked into the repository apply as they do in a web session.

The repository isn't present at the start. Startup has three stages:

1. **The tag.** The Slack message becomes the task, and Claude starts work in a fresh sandbox with no repository checked out.
2. **The clone.** When the message names a repository that an admin has granted to the channel, Claude clones it into the sandbox.
3. **The load.** After the clone completes, the repository's Claude Code configuration loads into the session.

Four locations load in the third stage:

```text
CLAUDE.md
.claude/CLAUDE.md
.claude/rules/*.md
.claude/skills/
```

Until the clone has happened, none of this configuration is in effect. The clone depends on two conditions together: the message names the repository, and an admin has granted that repository to the channel.

One part of a repository's Claude Code setup is excluded even after cloning. Hooks defined in the repository's `.claude/settings.json` don't run in a Claude Tag session.